A grant-submission agent keeps stumbling at the "Attach proposal" step. The developer's workaround has Claude click the button and then tries to steer the operating system's file picker, which is fragile.

The browser use tool (`browser_toolset_20260801`) has a member, or individual operation, built for this: `file_upload`. It sets the files directly on an `<input type="file">` element, which is more reliable than driving a native file chooser. It is disabled by default and is turned on with `"configs": {"file_upload": {"enabled": true}}`.

Its `target` must be an element reference such as `{"type": "ref", "ref": "ref_12"}`. A coordinate won't do, since the call needs the element's identity. References come from members like `read_page` and `find`, which tag elements. The files are given as `paths`, `document_ids` or both, with at least one required. The agent's code should accept paths only from a dedicated, allowlisted upload directory.